Before a planning meeting, a delivery manager wants the pile of waiting work and the upcoming iteration visible side by side, with room to adjust how much space each gets. The sprint planning view in the Canopy build plan is laid out that way. The plan (`prompts/canopy/BUILD_PLAN.md`) specifies Canopy, a JIRA-like app, in Anthropic's archived repository anthropics/riv2025-long-horizon-coding-agent-demo.

The view is split, with the backlog on the left, the sprint on the right, and a resizable divider between them. On smaller screens a tabbed view takes the place of the split. A dropdown selects which sprint to plan, and a "Create Sprint" button adds a new one. The sprint's details are its name, dates and goal, and the sprint can be edited inline. Issues are dragged from the backlog to the sprint.